**Keeping the hosting decision open on Microsoft Foundry**

A team that has not yet settled between Azure hosting and Anthropic hosting on Microsoft Foundry can pick a model whose adaptive thinking support exists on both. Adaptive thinking here means Messages API requests in which Claude sizes its own reasoning. Every model supported under Azure hosting is also supported under Anthropic hosting, which yields seven candidates: Claude Haiku 5.5; Claude Sonnet 5, 5.5, and 5.6; and Claude Opus 4.8, 5, and 5.5.